Planning a large backlog and launching it all at once are different things, so Anthropic's Python orchestration mode example for the Claude API limits them separately. In a normal run, the model may queue up to 200 subtasks in a single call to Workflow, the tool that fans work out to subagents, and `MAX_TOTAL_SUBTASKS` holds that limit. Only 10 subagents run at the same time, a cap named `MAX_CONCURRENT`, which the sequential PHP port ignores.